Investment memos are among the documents that Claude for Financial Services generates. For an investment committee, it produces documentation that includes financial analysis, market research and the investment rationale. Claude can follow a firm's standard templates when writing these memos, and it can maintain consistency across the different sections of a lengthy document.